**Two gear icons in the environment selector**

Gear icons appear on more than one entry in the environment selector of Claude Desktop's Code tab, and they lead to different places. A saved environment's gear edits that saved environment. The one on your own computer's entry opens the local environment editor. That entry is listed first under **Local** if the selector is below the prompt box, and it is **Local** itself if the selector is above. Hovering reveals the icon. With the selector below the prompt box, hovering may reveal nothing, which means you can't use the editor and must set variables for local sessions or dev servers by other means.